**When an endpoint is treated as exploratory**

An endpoint, meaning a specific measurement or observation that assesses the effect of the study intervention, will be considered exploratory if a protocol does not list it in an alpha conserving plan. This rule closes Section 3, Objectives and Endpoints, of `FDA-Clinical-Protocol-Template.md`, the NIH/FDA protocol template for Phase 2 and 3 trials supplied with the clinical-trial-protocol skill in the anthropics/healthcare GitHub repository.